Val Town has a plugin in the Claude marketplace (claude.com/marketplace/plugins) whose listing opens with "Build and deploy on Val Town." The plugin bundles two things: the Val Town MCP server and a set of platform skills. Topics that the listing names for those skills include HTTP vals, cron/intervals and SQLite.